A systems administrator, new to Office deployments, opens the XML file that installs Claude in her company's Office apps and expects to find some trace of users' chats in it. There is none, and she wonders where they are kept.

That file is the add-in manifest. The `claude-for-msft-365-install` plugin's export documentation describes it as "a **pointer, not a container**." It holds an `<Id>`, a `<Version>` and a `<SourceLocation>` URL, and no data. Office reads the manifest and opens the URL in an embedded browser, which is WKWebView on macOS and WebView2 on Windows.

Ordinary web rules apply from that point. The embedded browser gives IndexedDB storage to the page's origin, meaning `scheme://host:port`, exactly as Chrome or Safari would. The Claude Office add-in's chats are therefore in the storage for that origin on each user's machine.